Coloring gains green and losses red, charting the five largest holdings as bars, and showing sector allocation as a pie can each be requested from Claude in an ordinary sentence. The Claude Cookbook's portfolio example writes lines such as "Apply conditional formatting: green for gains, red for losses." and "Include a pie chart of sector allocation." directly in its prompt. The prompt is sent with Anthropic's Excel skill, whose `skill_id` is `xlsx`.